Two jobs in a furniture maker's assembly-manual generator refuse a new spending limit. One was launched without any limit. The other had its limit lifted last Tuesday. A third job, which still has a limit, takes the same Go update without complaint.

One rule in Claude Managed Agents (beta) explains all three. A session update with a non-null `budget` (`Budget` in C# and Go) is accepted only on a session that has a budget at that moment. A session created without one can't gain one, and a session whose budget was removed can't get it back.

The generator should therefore set a budget at creation on every job that might need a limit. To give more room, it should replace the cap with a new `max_list_cost` (`MaxListCost` in Go, in cents, so "500" is $5) and not remove it.